**Lowest latency for a Claude encryption key**

To keep latency as low as possible, a team places its Google Cloud KMS key for Claude customer-managed encryption keys (CMEK) in `us-central1` or `us-east5`. Other Cloud KMS locations work as well, so a key ring the team already owns elsewhere remains an option. When a new ring is wanted, `gcloud kms keyrings create` builds it, shown here for `us-central1`:

```bash
gcloud kms keyrings create <your-keyring-name> \
  --project=<your-project-id> \
  --location=us-central1
```